A solo game developer spends most of the day in a terminal, working with Claude Code, and keeps losing momentum whenever a change has to be made by hand in the game editor. She wonders whether her coding assistant could operate the editor for her.

Unreal Engine Skills, a Claude Code plugin listed in the claude.com plugin marketplace, is built for this. It lets a user control Unreal Editor directly from Claude Code, without leaving the terminal. The link between the two is the Model Context Protocol (MCP): Unreal Editor runs an MCP server, and Claude Code calls the editor's tools through it.

To set it up, she installs the plugin in Claude Code, enables the ModelContextProtocol and AllToolsets plugins in Unreal Editor, and starts the server with `ModelContextProtocol.StartServer` in the console. After that she can ask Claude for editor work in ordinary language.